**I'm just starting a small online business and saw Stripe in the Claude plugin marketplace. I assumed it's only a coding helper for checkout pages. Is that all it covers?**

The listing describes a wider scope. According to the Stripe plugin's page in the Claude plugin marketplace on claude.com, it is a way to accept payments and manage your business with Stripe. Building and debugging integrations with help from the Docs is one of the uses it names. The same description adds setting up hosting, domains and databases, and incorporating your company with Stripe Atlas. The listing's longer write-up does concentrate on developer work, such as payment integration guidance, error explanations and test cards.